An operations coordinator listed the tools her team relied on and wanted to see which would accept a Claude account for login. Zapier and HubSpot were at the top of her list.

When Anthropic launched the Sign in with Claude beta on December 16, 2026, users could sign in with Claude to plugins (connections between Claude and apps) from Airtable, Apollo, Clerk, Consensus, Descript, Evernote, Harvest, HyperFrames, Lucid, monday.com, Netlify, Runway, Sentry, Supabase, Supermetrics, Vercel, vidIQ, Webflow, Wix, WordPress.com, Zapier and Zoho. Two more, HubSpot and Plaud, were announced as coming soon. For the coordinator, that meant Zapier's plugin supported the option at launch, while HubSpot's did not yet.